**Q: Our config hardcodes Haiku limits as 200k in and 64k out. What should those constants be for Claude Haiku 5.5?**

Those figures describe Claude Haiku 4.5. Both limits are higher on Claude Haiku 5.5:

| Limit | Claude Haiku 4.5 | Claude Haiku 5.5 |
| --- | --- | --- |
| Context window | 200k tokens | 1M tokens |
| Maximum output | 64k tokens | 128k tokens |

Before you start filling the bigger window, account for cost: long prompts on Claude Haiku 5.5 are billed at higher prices under long context pricing. Nothing forces you to raise your `max_tokens` settings, as existing values stay valid, but thinking tokens count toward them on Claude Haiku 5.5.